Anthropic's article "Best practices for prompt engineering for 2026" recommends giving the AI explicit permission to express uncertainty rather than guess. The article says this reduces hallucinations and increases reliability. Its example prompt reads: "Analyze this financial data and identify trends. If the data is insufficient to draw conclusions, say so rather than speculating." The article describes the second sentence as a simple addition that makes responses more trustworthy by letting the model acknowledge limitations.